**Telling Claude Code the stack, commands and conventions**

Three kinds of information commonly need to reach Claude Code: what the project is built with, how to run it and how code should be written. Each can get its own Markdown heading:

```markdown
# Project

This is a Next.js 15 app using the App Router, Tailwind, and Drizzle ORM.

# Commands
- Dev server: `pnpm dev`
- Run tests: `pnpm test`
- Lint: `pnpm lint`

# Code Style
- Use 2-space indentation
- Prefer named exports
- All API routes go in app/api/
- Use server actions instead of API routes where possible
```

Saved in the project root, this text forms a typical CLAUDE.md file.